**I'm new to this and don't run Claude Code in auto or bypass mode. If I approve an MCP server's skill once, does that cover it for good?**

No, a new version of the skill needs its own approval. Under Skills over MCP, the beta that lets MCP servers deliver skills alongside their tools, Claude Code modes other than auto mode and bypass mode require approval at two points. The first comes before the server's skill loads for the first time. The second comes whenever there is a new version. Auto mode is the default, and it and bypass mode can load a skill without asking unless an ask rule or the connector's Ask setting applies.